**A newer timestamp on a group whose settings were not edited**

An RBAC Group's last-change time can advance even though nobody touched its Claude Code managed settings. If more or fewer groups now sit ahead of it in the order, its position has changed, and a position change counts just as a settings change does. The field that tracks both events is `updated_at`, given in RFC 3339 format by `GET /v1/organizations/claude_code/managed_settings/rbac_groups`. That endpoint is in the beta Claude Code Managed Settings API for Claude Enterprise organizations.